**Q: We integrate with Cashfree's APIs directly. Is the Claude connector just for ops people looking at dashboards, or is it aimed at developers too?**

Both groups are the intended audience. The Cashfree listing on the Claude marketplace says the connector is built for operational visibility and for developer workflows. It also says the connector is evolving beyond dashboard actions to support the full suite of Cashfree, Payouts, SecureID, PPI and Partners APIs used in real-world integrations. The wording matters here: "is evolving" describes work in progress, and the listing does not claim that coverage of all those APIs is complete. The tools named on the listing, such as create_order and get_payment_by_id, are a more concrete guide to what the connector offers.